**Q: Procurement thinks we can buy Claude through AWS Marketplace, and our infrastructure team says it isn't tied to one cloud. Are they both right?**

Both are right. Anthropic states on its Claude for Financial Services page that Claude can be bought through AWS Marketplace, which confirms what procurement heard. The infrastructure team is also correct, since Claude runs on three clouds: AWS, Google Cloud, and Azure. Anthropic lists flexible deployment across those three providers as part of what it offers financial institutions, together with a dedicated financial services solutions team and partnerships for enterprise rollout.